**Q: Before Claude Cowork, I assume the hard part of making internal resources for HubSpot's writers was producing the content itself. Is that right?**

No, Tim B., Principal AI Technical Specialist at HubSpot, said the opposite: "Before Cowork, the content wasn't hard, the infrastructure was." In Anthropic's Q&A with HubSpot leaders, Tim B. explained that building something polished and gated for non-technical writers at HubSpot meant one of three things: filing requests, learning new tools, or producing something that looked DIY. The remark related to an internal AI enablement hub for HubSpot's blog team, which Tim B. built in Claude Cowork as a Claude artifact on the company's enterprise plan, gated to HubSpot by default.